**Batch processing and async tools**

Batch processing on the Claude API doesn't support async tools, the Messages API feature in which your application answers a slow tool call with a running result and sends the outcome later. In a batch, a request ends with an `errored` result if it includes the wait tool or a `status` on a `tool_result` block. Either one is enough to cause that outcome.